**The first add went through: duplicate errors on Claude Tag retries**

An add-credential request sent twice to the Claude Tag API (beta, limited to Claude Enterprise organizations) can be refused the second time because the Bundle now has a credential with those hosts and path prefixes. That duplicate is usually your own, created by the first attempt, so further action isn't needed. The response names it in `error.details.credential_id`. You can recognize the situation by status `409`, a message about matching `allowed_hosts` and `path_prefixes`, and the code `credential_already_exists`.